**Insider One in the Claude Marketplace: An Overview**

Among the plugins listed in the Claude marketplace is Insider One, which lets users query the Insider One CDP and APIs using natural language. A person types a question in ordinary words, and the plugin handles the query against Insider One's platform.

The marketplace listing refers to the component behind this capability as Insider MCP. In the listing's description, Insider MCP enables AI-powered clients to query the Insider One CDP and APIs securely and in natural language. The access it provides is described as controlled and read-only, so the connection is for reading information and is not a channel for changing it. The listing adds that Insider MCP respects the authentication, permission and governance models that already exist.

Three tools are named for the Insider One plugin, and all three names refer to email:

- `list_email_campaigns`
- `get_email_campaign_analytics`
- `get_email_overall_analytics`

The names begin with either "list" or "get", verbs that describe retrieval, which matches the listing's statement that access to Insider CDP and APIs is read-only. One name refers to email campaigns as a list, one to analytics for email campaigns, and one to overall email analytics.